**Honestly I enjoy tinkering with prompts, and I'm on round six of cost edits for the same Claude model. Are the big savings still ahead?**

Probably not. When you edit a prompt to lower a Claude app's cost and measure each variant on an eval, the wins arrive in rounds 1 and 2. That is why a cost-reduction search caps prompt work at about 3-4 rounds, and round six is past the cap. The count is per model, so a different Claude model in your search gets its own 3-4 rounds. You may also stop sooner: two consecutive variants that fail to beat your best prompt by more than the eval's noise band (its run-to-run variation) end the rounds. These figures reflect representative benchmark evals, so re-measure on your own.